**Limiting model choice in Claude Code to an allowlist**

Every model is selectable in Claude Code until an allowlist says otherwise. One list covers four places where a model gets picked: the main session, subagents, skills and the advisor. Its entries are aliases or model IDs, and its key is `availableModels`.

```json
{
  "availableModels": ["sonnet", "haiku"]
}
```

Here the choice narrows to the Sonnet and Haiku families. A gap remains under prefix matching, which is the default: the option named Default may land on an unlisted model, and closing that gap is the job of `enforceAvailableModels`.